Handling tool calls, in Claude Platform's tool use, covers three tasks on the application side. The first is parsing the `tool_use` blocks in which Claude calls a tool. The second is formatting the `tool_result` responses that carry a tool's outcome back to Claude. The third is dealing with errors, which uses `is_error`. The SDK tool runner, in beta on every model, is the alternative to handling tool calls and tool results manually.